The cloud operations lead at a fintech startup has decided that Claude requests to Amazon Bedrock should go out on the priority tier. Amara, who manages the desktops, assumed she would need a proxy to add a header to every request.

Claude Desktop on 3P, the third-party inference deployment, sends the header itself. The key `inferenceBedrockServiceTier`, an enum available since version 1.5186.0, accepts `flex` or `priority`, and the app passes the value as the `X-Amzn-Bedrock-Service-Tier` header.

```xml
<key>inferenceBedrockServiceTier</key>
<string>priority</string>
```

In the in-app configuration window, the field is **Bedrock service tier**, and it is optional for bearer token, in-app AWS sign-in and named profile authentication. On-demand is not one of the two allowed values. If the startup later wants on-demand, Amara leaves the key unset.